`claude mcp reset-project-choices` is the Claude Code command to run after you rejected a project-scoped MCP server from `.mcp.json` and now want to use it. Run it, restart Claude Code, and approve the server.

```
claude mcp reset-project-choices
```

These servers can require a one-time approval in an interactive terminal session. If `/mcp` simply shows the server as pending approval, restarting Claude Code and approving it when asked is the fix.